**On Amazon Bedrock our current Claude model uses a geographic prefix. I'll just put the same prefix on Claude Opus 5.6, correct?**

Not without checking. Claude Opus 5.6 might not take the prefix you use today, so look up which prefixes it accepts before you switch.

The `bedrock-runtime` ID for the model is `global.anthropic.claude-opus-5-6`. Its leading `global` has a concrete effect: AWS may route your requests worldwide. Holding requests inside one geography requires that geography's prefix in the ID instead. Adopting the `global` ID therefore changes your routing from what you have now, and reusing your old prefix works only if Claude Opus 5.6 supports it.